**Resumable Messages overrides other features' stop handling**

Resumable Messages, a beta feature of Claude Platform (header `resumption-2026-10-08`), comes with its own fixes for turns that stop unfinished and for resuming requests that fail. The fixes apply to a request that enables the feature. Where another Claude Platform feature describes steps for the same stop, the Resumable Messages steps replace them for that request.